Austin Lau, growth marketing lead at Anthropic, said he first turned to Claude Code for long, multi-step tasks that chat wasn't equipped to handle. The work was non-technical, and he used Claude Code for it because Claude Cowork did not exist yet. By his account, within a week he went from not knowing what a terminal was to building Claude Code workflows that completed 30-minute tasks in 30 seconds. In his article of June 3, 2026, he said 90% of his work happened in Claude Cowork.